**Questions and answers: reading HubSpot data correctly in lead-triage**

The lead-triage skill in Anthropic's small-business plugin scores inbound HubSpot leads, and it warns Claude about several places where a shortcut gives a wrong answer.

*Where do industry and employee count come from?*
They come from the company associated with the lead. The contact record is not the place to read them. The company fit score compares those two values with the owner's ideal customer profile, or ICP.

*What if the owner never defined an ICP?*
The default applies: any industry, with 1–50 employees.

*Is the number of notes on a contact enough to judge urgency?*
No. Urgency combines lead age, stage duration and a keyword check for notes containing "urgent / ASAP / deadline / budget approved". That check needs the text of the notes, which Claude fetches through the contact → notes association. The note count alone cannot fire it.

*Does `onboarded: false` mean the HubSpot portal is empty?*
Not by itself. The `get_user_details` call returns an `onboarded` flag, but a portal can report `onboarded: false` and still hold hundreds of contacts. The test is the count of contacts.

*What happens when the portal really has nothing in it?*
If the pull returns zero contacts of any lifecycle stage, the skill treats the portal as empty and not as wrongly filtered. Claude says so in a single line and does not diagnose lifecycle stages. It offers two ways forward: HubSpot's own setup through `manage_onboarding` with the action `SET_GOAL`, or the "No HubSpot?" path, in which the owner pastes or uploads a lead list for scoring.